Replies to customer reviews carry the business owner's name, are visible to the public and stay up permanently. For those three reasons, the review-reputation skill in Anthropic's Small Business plugin rates a guessed voice as worse in review responses than anywhere else in the plugin. Its remedy is a reading step that comes ahead of any writing: Claude first opens the plugin's voice profile, `shared/voice-profile.md`, and only then drafts the reply.